**Clinical data abstraction and why it resists automation**

Hospitals produce large volumes of documentation every day: physician notes, lab results, medication records, surgical reports and more. Clinical registries need specific answers that are buried in those records, and extracting them is called clinical data abstraction. A registry might ask whether a surgical patient developed an infection within 30 days, what the patient's BMI was at admission, whether antibiotics were given in the correct window before incision, or what the door-to-balloon time was.

Anthropic's case study of Carta Healthcare puts numbers on the manual effort. Trained abstractors search the electronic medical record for one hour per case on average, and a complex case can take five or six hours. One health system might have more than 22,000 surgical cases to abstract in a year, at a cost of over 11,000 hours of labor.

Volume is only part of the difficulty, according to the case study. Documentation is messy, inconsistent and often spread across several systems and formats. A correct registry answer may call for interpretation, for reconciling notes that conflict, and for understanding clinical intent, so traditional automation often falls short.

Hospital systems add another obstacle. Andrew Crowder, Vice President of Engineering and CISO at Carta Healthcare, described traditional extraction and integration workflows as "notoriously brittle," different from one system to the next, and prone to breaking when electronic medical records are upgraded. Carta, he said, needed an approach that did not depend on fragile, site-specific processes.

Carta Healthcare itself began with frustration over slow, manual data collection at Stanford Children's Hospital. The medium-sized North American company, which uses the Claude Platform with AWS as its partner, pairs AI with clinical expertise to make abstraction faster, higher in quality and lower in cost. It calls this "hybrid intelligence."